**Where the Excel demo agent's skill is kept**

To inspect the spreadsheet skill that the Excel demo agent draws on, look inside the agent's own folder, `excel-demo/agent`, in the anthropics/claude-agent-sdk-demos repository. The skill is called xlsx, and it gives the agent abilities such as creating spreadsheets and analyzing their data. Its files are grouped in a single directory below that folder, at the path `.claude/skills/xlsx/`.